Code with Claude is a series of developer events that Anthropic hosts. Each event runs for a day and offers three kinds of activity: hands-on workshops, live demos of new capabilities, and conversations with the teams behind Claude. Code with Claude Tokyo, dated 10 June 2026, is one event in the series, and Anthropic also listed events in San Francisco and London.